**Doubled backslashes in a Windows MCP project path**

Each backslash appears twice when a Windows project path is given to Claude for Desktop for the C# weather server of the Model Context Protocol (MCP) tutorial, as in `C:\\ABSOLUTE\\PATH\\TO\\PROJECT`. That path is the third item of the `args` array, following `--project`. The lines belong to the server's entry under `mcpServers` in the configuration file `claude_desktop_config.json`:

```json
"command": "dotnet",
"args": ["run", "--project", "C:\\ABSOLUTE\\PATH\\TO\\PROJECT", "--no-build"]
```